**One document, two audiences**

A vendor's account manager has asked Felipe, a product counsel, for a copy of the privacy write-up he is about to generate. Felipe also wants the full version for his legal colleagues.

The `pia-generation` skill, in the privacy-legal plugin of Anthropic's anthropics/claude-for-legal repository, addresses this when drafting a Privacy Impact Assessment. It lists vendors among the destinations that waive privilege protection. When a destination looks outside the privilege circle, the skill tells Claude to flag it and offer three options:

- (a) the privileged version for legal only
- (b) a sanitized version for the broader channel
- (c) both

Felipe's case fits option (c). The skill rules out silently applying a privileged header and then helping paste the output somewhere the header won't protect it.